**No `status` on local sessions?**

*Listing `/v1/compliance/apps/sessions/local`. I get `updated_at` but no `status`. How do I tell what state a session is in?*

There is no state to read. A local session, meaning one that runs on a user's machine, has no server-side lifecycle status in the Compliance API for Claude Enterprise organizations. The object therefore includes `updated_at` and omits `status`. Retention is what decides whether a session is visible.

The capture model explains this. Anthropic records a local session as the series of Claude API calls, also called inference calls, that the client sends while the session runs. Retention is applied to every captured call separately, so the early calls of a long session can expire while its later calls remain available. For a signal of recent activity, look at `updated_at`.